# Code review: a non-interactive Claude Code job on Bedrock

The script under review runs Claude Code with `claude -p` in a deployment already configured for Bedrock.

```bash
export ANTHROPIC_BEDROCK_SERVICE_TIER=flex
export CLAUDE_CODE_FORK_SUBAGENT=1
claude -p "Update the changelog" --dangerously-skip-permissions
```

**Line 1.** The value is valid. The variable arrived in 2.1.122 (April 28, 2026) and selects one of three Bedrock service tiers: `default`, `flex` or `priority`. It travels as the `X-Amzn-Bedrock-Service-Tier` header, so the job needs 2.1.122 or later.

**Line 2.** Approved for this runner. Claude Code 2.1.121 (April 28, 2026) made `CLAUDE_CODE_FORK_SUBAGENT=1` work in non-interactive sessions, which covers both `claude -p` and the SDK.

**Line 3.** Please confirm that the flag's reach is intended, because it grew twice. In 2.1.121, `--dangerously-skip-permissions` stopped prompting for writes to `.claude/skills/`, `.claude/agents/` and `.claude/commands/`. In 2.1.126 (May 1, 2026), it began bypassing prompts for writes to `.claude/`, `.git/`, `.vscode/`, shell config files and other previously protected paths. Catastrophic removal commands still prompted as a safety net. On 2.1.126 this job can therefore write to `.git/` without asking.

**Monitoring.** If a dashboard reads this job's OpenTelemetry data, check its parsing. Version 2.1.122 began emitting numeric attributes on `api_request` and `api_error` log events as numbers instead of strings, and it added the `claude_code.at_mention` log event for `@`-mention resolution. Version 2.1.121 added `stop_reason` and `gen_ai.response.finish_reasons` to LLM request spans, along with `user_system_prompt`, which was gated behind `OTEL_LOG_USER_PROMPTS`.